**Can I estimate a difficulty router's savings using only my toughest eval cases? They're the ones I have labeled.**

That test defeats itself. A difficulty router uses a predictor to decide which requests go to a big model and which go to a cheaper one. On a hard subset, everything routes to the big model, so you pay the routing overhead and save nothing.

A router's savings exist only on the full traffic distribution, so in a cost-reduction search for a Claude-powered app it can be priced only on that full frame, easy requests included. Even then, treat any projected saving as paper-only until the predictor itself has been tested. A calculation that assumes correct routing has not shown that the predictor routes correctly.